The error dashboard of a podcast show-notes service groups Claude API failures by status code, and one bucket keeps growing. Its maintainer wants a separate chart for each problem with thinking, the reasoning Claude does before it answers.

Status alone can't separate them, because these thinking errors are all 400 `invalid_request_error` responses:

- modified thinking blocks
- an invalid signature
- a missing signature
- a thinking block in a `user` message
- `cache_control` on a thinking block
- a request that ends with thinking
- adaptive thinking on a model that doesn't support it
- `budget_tokens` sent with adaptive thinking
- a `display` value that isn't accepted

The message text is what differs from one to the next. The maintainer logs the whole message and groups on it, using strings such as `adaptive thinking is not supported on this model`.